A setting placed on a fallback entry (one listed model for retrying a refusal) can have no effect when the request is streamed. Moving the value onto the request, or making that request without streaming, solves the problem. The behavior belongs to Claude Platform's beta client-side fallback middleware in the Ruby, Java, C#, and TypeScript SDKs, where a streamed retry takes just two fields from the entry: `model` and `speed`.